The value `2026-10-21` appears among the headers of Anthropic's example call to `GET /v1/organizations/workspaces/{workspace_id}/members`, the Claude API's beta List Workspace Members endpoint. It is sent as a string alongside the `Authorization` header. The header that carries it is `anthropic-version`, which this endpoint lists as optional, so the example shows the header in use without the endpoint requiring it.